**Q: I assumed the MCP Registry was tightly curated, with reviewers turning away anything below a quality bar. How strict is it really?**

It is much looser than that. The moderation policy of the official Model Context Protocol (MCP) Registry is permissive by design, and only four kinds of servers get removed: those with illegal content, those containing malware, spam, and servers that are completely broken, meaning they do not function at all. A server outside those four categories stays, even if it is low in quality or buggy. The registry also gives no guarantees that moderation happens, so a listing should not be read as a sign of review. The registry is in preview, and the policy may change.